**Q: We have several tools connected, and one of them is flaky. I assume the report-builder skill in Anthropic's Small Business plugin queries them one after another and stops if one fails?**

A: Neither part holds. The skill dispatches every data source call in a single parallel batch, so the sources are tried simultaneously rather than in sequence. It uses the metric-to-tool mapping in `reference/data_sources.md`, which ties each metric to the tool that supplies it.

When a source errors or returns nothing, the skill tells Claude to record that and move on. Its instruction is direct: "Never block the whole report on one bad connector." Your flaky tool's failure would be recorded, and work on the report would continue with the other sources.